**How long can an agent chain tool calls before it's stopped?**

*Capacity planning for self-hosted Claude Managed Agents. I assumed an agent could loop on tools indefinitely.*

It can't. The session's primary thread gets at most 500 replies in a row that call tools with no answer from a worker (the process that runs tools such as `bash`) or a client between them. An agent that calls only MCP tools can run into this, and the number can't be changed.

At 500, the turn ends with `tool_use_limit_reached_error`. Sending a `user.message` continues the session. Should your client send that message automatically, set a session budget as well, since the session can otherwise spend an unlimited amount.